**What `/cd` drops and keeps in Claude Code**

`/cd <path>`, which moves a Claude Code session to a different primary working directory, also cleans up after the directory being left. It disconnects that directory's project MCP servers and local-scope MCP servers, along with the servers of any plugins that are no longer enabled after the move. The previous directory's additional directories are replaced by the new directory's. Directories you added for this session with `--add-dir` or `/add-dir` are kept.